**Briefing: Deid, by roselabs**

**Who makes it.** Deid is a Claude marketplace plugin from a developer called roselabs. Its listing shows the developer tier Verified, the label for plugins whose developers have had their identity verified by Anthropic. The listing offers an "Add to Claude" link that opens in a new tab.

**What it needs.** A Mac with the Deid application is required.

**What passes to Claude, and what returns.** The listing describes a round trip in three steps:

1. On the user's computer, names and other personal information in a document are replaced by placeholders, meaning substitute markers for the real details.
2. Claude is given the document's text in that altered form and produces an answer.
3. Back on the user's computer, the original information is put into Claude's answer.

**What triggers it.** One of the plugin's components, named deid in lowercase, carries a description that says when it should be used. One occasion is a user's request to work on whatever document is open in the Deid application. Another is a user's request to have a file de-identified before any work on it begins, so that placeholders are in place first. These usage conditions come from the component's own description in the marketplace listing for the roselabs plugin.